Creating a Kubernetes RuntimeClass called `runc` is one step, and telling the sandbox chart of self-hosted Claude Managed Agents to use it is another. On Amazon EKS the chart also has to be stopped from making a class of its own, which `create: false` does. Both settings sit under `runtimeClass` in the sandbox values file, `cma-values.yaml`:

```yaml
runtimeClass:
  name: runc
  create: false
```